A startup founder tells Claude she wants her company's crypto holdings added to Tres Finance, without saying whether she means her Ethereum addresses or her Kraken account.

Step 0 of the tres-wallets-upload skill, from the TRES Finance plugin for Claude Code, resolves this. Before doing anything else, Claude is told to ask her with the `ask_user_input_v0` tool:

```
question: "What would you like to add to Tres?"
options:
  - "On-Chain Wallets (Ethereum, Solana, Bitcoin, etc.)"
  - "Exchange Accounts (Binance, Coinbase, Kraken, etc.)"
type: single_select
```

The question is single-select because each answer opens a separate flow. Choosing on-chain wallets sends Claude to Step OC-1 of the on-chain flow. Choosing exchange accounts sends Claude to Step EX-1 of the exchange flow. For her Ethereum addresses she picks the first option, and for Kraken the second.